**Getting a refused Claude Code subagent to launch**

To hand a subagent the full set of tools that subagents can use, drop the `tools` field from its definition instead of listing names. To keep a list, compare the entries that Claude Code reported with the tools available to subagents and fix the wrong ones, such as `Grpe` written for `Grep`. Entries for tools missing from the session, for example those of an unconnected MCP server, should come out. These edits address Claude Code's "Agent would be spawned with zero tools" refusal.